# Troubleshooting: logging Salesforce calls with Claude in Chrome

These entries apply when Claude in Chrome reads meetings from Google Calendar and drafts Salesforce activity logs for them.

## A meeting shows "Needs input" instead of "Ready to log"

In the example workflow, this status appears for a NewCo discovery call, because Salesforce holds no contact that matches the attendee's email, alex@newco.io. Claude flags the meeting and puts three options to the user:

- Create a new contact record.
- Log the activity against the Account only.
- Skip this call.

Reply with the option that you want.

## The attendee belongs in Salesforce but isn't there yet

Adding the contact and linking the call don't need separate requests. Claude can create the missing contact and attach the activity to the new record in one step, and it can be pointed at the email signature in the calendar invite for details:

```text
Go ahead and create a contact for Alex at NewCo. His title is Director of Partnerships—you can pull the rest from his email signature in the calendar invite. Then log the activity against that new record.
```

## You want Claude to work in both apps without tab switching

Drag the Google Calendar tab and the Salesforce tab into Claude's tab group, which highlights the tabs that Claude can access. With both inside, Claude reads attendees and looks up contacts simultaneously.

## Claude stops before clicking "submit"

This is expected behavior. Claude in Chrome requests approval ahead of "send," "publish," "post," "submit" and similar action buttons. Submitting a form, sending an email, posting to social media and messaging someone on your behalf all wait for your approval.